Before Claude Code can export chats from the closed standalone Claude Science app, a few preparations are needed. Claude Code must run on the very computer or server where the app was used. Anyone who started the app with the `--data-dir` or `--config` option needs to include their data folder's path in the export prompt. The app itself must be completely quit beforehand, and on a server the way to do that is to run `claude-science stop`. Use this method only if you're permitted to use Claude Code with those chats.